Planning the scopes for a key that invites people to a Claude Enterprise organization or changes their roles starts with the role being assigned. Just two can be set through the Admin API. A standard member gets `user`, which `write:members` covers. A member whose permissions flow from group-attached custom roles gets `managed`, and that assignment needs both `write:members` and `write:rbac_groups` on the key.